An unconfirmed cause for a machine stoppage has to read as a proposal, and the reader should also see whether a technician is still awaited or the technician step was skipped. The claude-for-manufacturing plugin's downtime record contract asks `daily-production-report` for both. It presents the cause as proposed rather than established whenever `diagnosis_state` is `advisory`. Beside that cause, in the report and on the dashboard alike, it states which value applies when `technician_step` is `pending` or `skipped`.